**A quiet log on the day a key is replaced**

A museum's audio-guide team has seen no new Access Transparency events for a long while. Its developer fears that after a key change, an updated tool will be left with a latest checkpoint signed only by the old key.

Anthropic's process for the Access Transparency transparency log (beta) covers idle logs. A checkpoint is the log's signed statement of its contents. When a new key takes over from the ECDSA key, three things happen on one day, called the switch date:

1. Signing moves to the new key.
2. The `axt-verify` release containing that key is published. This verification tool has its keys built in.
3. Each organization's most recent checkpoint is issued again under the new key, even where no entries were added.

The museum's log thus gets a checkpoint signed by the new key without waiting for another event.